Marco wrote a small Model Context Protocol (MCP) server that a code editor launches locally over stdio. He wants to tell the editor how long to keep the tool list, but his habit of setting a web response header doesn't apply, because there are no headers here.

MCP proposal SEP-2549 (Final, created 2026-04-09) puts the freshness lifetime in the JSON response body as `ttlMs`, in milliseconds:

```
{ tools: [...], ttlMs: 300000, cacheScope: "public" }
```

The proposal passed over HTTP `Cache-Control` headers because MCP is transport-agnostic. HTTP-based transports could theoretically use them, but MCP also runs over stdio and over pluggable transports where HTTP headers may not be available. A body field works uniformly on all of them. The companion field `cacheScope` says who may cache the result, and `"public"` suits a list identical for all users. The current MCP specification holds the authoritative requirements.